**Which model Claude Tag fast mode uses**

Fast mode in Claude Tag, the option for faster output at a higher cost per token, runs on Opus models. A Slack thread that is on an Opus model remains on it. A thread on any other model, Sonnet for example, is moved to the newest Opus model the user can use, and Claude's reply names it. The speedup occurs only if that Opus version supports fast mode. The feature needs a Team or Enterprise plan and an Owner's permission for the organization.